Kofi, a new team lead, notices inconsistent behavior in his Slack channel. Sometimes the assistant replies to a message that never named it, and other times a question he posts gets no answer from it. He wants to know how to get a reply reliably.

With Claude Tag, Claude working in a Slack workspace, an `@Claude` mention guarantees a response. Without a mention, Claude may still respond when it judges that a reply is warranted, but that is not guaranteed. Once it has been mentioned in a thread, it follows the rest of that thread and may reply there without being mentioned again, which explains many of the unprompted answers.

When Kofi needs an answer to a new channel message, he includes the mention:

```text
@Claude where are we on the launch checklist?
```